**Limiting a plugin to certain Claude Code versions**

A plugin author may want Claude Code to skip a plugin on versions it wasn't built for. Since the 2.1.323 release of November 12, 2026, the author can declare a version range, and Claude Code declines to load, install or update the plugin when its own version falls outside that range. When installing or updating, it selects the most recent plugin version whose range matches. The declaration goes in `plugin.json`, under `engines["claude-code"]`.